An equity research associate finishes a valuation and gets a share price so far above her expectations that she doubts it. Before sending the draft to her senior analyst, she wants a list of things to examine.

For an implied price that is far too high, the dcf-model skill's troubleshooting guide in Anthropic's anthropics/financial-services repository gives four checks on a discounted cash flow (DCF) model. First, she checks that terminal value, the value assigned to the years beyond the projections, isn't more than 80% of enterprise value (EV). Second, she verifies that terminal growth is less than WACC, the weighted average cost of capital. Third, she reviews whether the growth assumptions are realistic. Fourth, she considers whether margins are too optimistic.

The repository's README adds that its agents draft analyst work product for review by a qualified professional and do not make investment recommendations.